Every night, an operations analyst named Hana wants a copy of what her MCP server's tool list looks like, kept as a file she can open later. She has been copying results out of the terminal window. The MCP Inspector CLI can write the file itself: `--output <path>` sends the result to that path instead of stdout. The companion flag `--output-format` controls what goes in the file, and its default, `json`, writes the whole result pretty-printed. Hana therefore needs only the path:

```bash
mcp-inspector --cli node build/index.js --method tools/list --output tools.json
```

Adding `--output-format json` explicitly gives the same file. The alternative value, `raw`, exists only for `tools/call` and `resources/read`, so the default is the right one for a listing.